**One-off script, one small .txt file. Can I skip the upload step and still get Claude to summarize it?**

Yes, the Files API isn't required for this. Read the file in Python and place its contents, together with your instruction, in an ordinary `text` block of a Claude Messages API request:

```python
import anthropic

client = anthropic.Anthropic()

with open("document.txt") as f:
    text_content = f.read()

response = client.messages.create(
    model="claude-opus-5-6",
    max_tokens=1024,
    messages=[
        {
            "role": "user",
            "content": [
                {
                    "type": "text",
                    "text": f"Here's the document content:\n\n{text_content}\n\nPlease summarize this document.",
                }
            ],
        }
    ],
)

for block in response.content:
    if block.type == "text":
        print(block.text)
```

The request contains no `file_id` and no `document` block. The reply arrives as a list of blocks in `response.content`, so the final loop checks each block's `type` and prints only the text ones.